**Q: ACME Mobile merchant portal in commerce-agents: what does it handle?**

A: In the telecom example of Anthropic's anthropics/commerce-agents repository, the portal is the merchant-facing web app for the demo carrier ACME Mobile. It reads churn and shows the subscriber base per plan. It also stages plan price moves, meaning it prepares a price change for review, and each staged move states how many lines it touches. The portal then applies those moves from the preview card, the card that displays the staged change. One of the README's sample portal prompts exercises the churn reading: "Show me churn by plan across the base. Which plan is bleeding, and since when?"